**`chatTabEnabled`**

`chatTabEnabled` makes Chat available in Claude Desktop on third-party (3P), and it defaults to off. The key matters only where `desktopHome` is unset and Unified Claude, which combines chats and tasks, is off, as in some earlier versions of Claude Desktop. Under those conditions the app won't start or continue a Chat conversation unless `chatTabEnabled` is `true`. Conversations created before an admin switched the key off are refused as well.